`prior-auth-review-skill` in Anthropic's anthropics/healthcare repository requires three healthcare MCP connectors, the MCP servers it calls during a prior authorization review. The CMS Coverage MCP Connector supplies Medicare coverage policies (NCDs and LCDs). The ICD-10 MCP Connector handles diagnosis code validation and lookup. The NPI MCP Connector verifies healthcare providers via NPPES.